Advisor consultations in Claude Managed Agents (beta) take place in the middle of a turn. The session's primary thread asks an advisor model for guidance, for example on planning an approach or reviewing work, and then continues doing the work itself. No other thread in the session can consult the advisor. Billing for these consultations follows the advisor model's rates. On Amazon Bedrock, advisor models are not available.